A support analyst notices that a travel assistant gets a second opinion on some answers but not on others, and she can find no button or request that triggers it. In the road trip planner quickstart, nobody asks for the review.

The planner, a Claude Managed Agent configured on `claude-sonnet-5`, has a `multiagent` roster that lists one other agent, the Plan reviewer. The roster grants the capability, and the planner's own system prompt decides when to use it: a new day-by-day itinerary gets reviewed, while a quick factual answer does not. Searching tool calls or app requests turns up nothing, because sending the draft is neither of those. Its only trace is the thread events on the session stream, such as `session.thread_created`, `agent.thread_message_sent` and `agent.thread_message_received`.